An integration engineer wants Anthropic's PHP library to catch bad input before it leaves the machine, tidy the order of what callers send, and throw when the server returns a value it doesn't recognize. He opens a pull request doing all three.

The review instructions in REVIEW.md of anthropics/anthropic-sdk-php tell reviewers to report each of these as Important. First, a client-side copy of validation that the API already does is flagged. Second, code that validates, reorders, defaults or drops any part of a request the caller built is flagged, so his reordering has to go. Third, code that fails on an enum member, union variant or field that this SDK version does not know is flagged. To satisfy these rules, his change should leave validation to the API, pass the caller's request along as built, and keep working when an unknown value appears.